**A 36% hours gap and the rule it supports**

A 36% gap in hours was once explained by a 0.5-minute tool-change time that had only been assumed, with nothing to show anyone it was a guess. That case is the justification given for tagging each setup and tool-change figure as either `basis: measured` or `basis: assumed`. Under this rule, a rough number from an estimator goes in as assumed and is never treated as plant data. The requirement belongs to Step 7 of the `onboarding` skill in the Claude for Manufacturing plugin.